**Prefix check and message roles**

On Claude models with preserved thinking, such as Claude Opus 5.6, the prefix check verifies that `system`, `tools`, and the messages ahead of a resent thinking block match what was there when Claude produced it. No role is exempt. Changing, inserting, moving, or deleting an earlier message counts, whether it is a user turn, an assistant turn, or a `role: "system"` entry in `messages`. The threshold is low: one different word in a tool description is a change, and so is edited text that comes before a thinking block in the block's own message.